**We alert on 404s to catch dead Compliance API keys. Good enough?**

That alert watches the wrong status. When the key is of a type that the Compliance API accepts but fails to authenticate, every endpoint returns 401 Unauthorized. The accepted types are the Compliance Access Key (`sk-ant-api01-...`) and the Console Admin API key (`sk-ant-admin01-...`). A 401 indicates that the key is not recognized, has been deactivated or has expired, so re-enable or replace it before you resend.

The bare 404 `Not found` covers a different case on most endpoints: no key was sent, the key is of another type such as a Developer API key (`sk-ant-api03-...`), or the path does not exist. To catch dead keys of the right type, alert on 401.